**Vendor-link approval means we automatically get both zero data retention and EFS, right?**

Not automatically. After Anthropic approves a company that applied from a software vendor's link, the Claude requests sent through that vendor can get two separate things:

- A data retention exemption, which depends on the vendor having Legacy zero data retention (Legacy ZDR) and having completed its own steps with Anthropic.
- Enterprise Frontier Safeguards (EFS, in beta), which your requests get only if the vendor supports it.

Scope matters as well. Through the vendor, the approval extends only to your company's internal use, and you are asked to confirm that in the application.